**What does a cloud environment's config actually look like when the Claude API sends it back after an update?**

An example response from the beta Update Environment method (`POST /v1/environments/{environment_id}`) shows a cloud environment's `config` with `"type": "cloud"` and two nested objects:

```json
{
  "networking": {
    "allow_mcp_servers": false,
    "allow_package_managers": true,
    "allowed_hosts": ["api.example.com"],
    "type": "limited"
  },
  "packages": {
    "apt": [],
    "cargo": [],
    "gem": [],
    "go": [],
    "npm": [],
    "pip": ["pandas", "numpy"],
    "type": "packages"
  },
  "type": "cloud"
}
```

The `networking` object has type `"limited"`, an `allowed_hosts` list, and the booleans `allow_mcp_servers` and `allow_package_managers`. The `packages` object, of type `"packages"`, holds one list each for `apt`, `cargo`, `gem`, `go`, `npm` and `pip`.